**Q: In a Claude Code plugin hook, how do I know whether a permission check came from a subagent? And can I see what approval the org demands for that tool?**

Both became possible in Claude Code 2.1.290 (October 5, 2026), through two additions to `tool.check`:

- `agentId` was added to the `tool.check` event of plugin hooks. It lets a hook tell a subagent's permission check apart from the main session's.
- `ceiling` was added to the question and the verdict that a mod's `tool.check` hook reads. It names the approval an organization requires for a tool.

Read `agentId` to learn who is asking, and `ceiling` to learn what the organization requires.